During live escape-room sessions, a game master's tablet asks Claude Opus 5.5 for improvised clues and story beats while players wait with the clock running. The developer likes what the model writes but finds that the text arrives too slowly, and she has considered rewriting all her prompts for another model.

Fast mode addresses this without a model change. It provides faster output from Claude Opus 5.5, so she keeps the model that her prompts were tuned for. The trade-off is cost: fast mode is billed at premium pricing, so a budget built on the base rates of $4 per million input tokens and $20 per million output tokens won't describe it. She can weigh that premium against the players' waiting time and check the fast mode rates before enabling it.